**Reading a session title: "The 1% problem" phrase by phrase**

Federation's CEO and founder is the listed presenter of a Code w/ Claude 2026 session whose full title is "The 1% problem: How domain expertise + Claude let a 2-person team hit #1 on a global classification benchmark." The title is compact, and the session's published description fills in several of its parts. The table pairs phrases from the title with what the description says about them.

| Phrase in the title | What the session description adds |
|---|---|
| "domain expertise" | In trade compliance, it creates a moat that foundation models alone can't cross. |
| "Claude" | The team's work was built on Claude. |
| "a 2-person team hit #1" | Federation's CEO and founder shares how the team did it. |
| "a global classification benchmark" | The benchmark is Alibaba's global HS classification benchmark, in trade compliance. |

One further claim appears in the description without a matching phrase in the table. It characterizes trade compliance as a field in which a single wrong answer costs millions.

Put together, the account runs as follows: two people, building on Claude and drawing on domain expertise, took the top position on Alibaba's benchmark for HS classification. The ranking, the cost of a wrong answer and the moat are all claims made in the description of Federation's session, and they should be attributed to it when repeated.